A ski resort's IT lead has a new, tested deployment carrying Claude's calls to the lift-maintenance server. He assumes that the extra Docker Compose machine he attached last season has picked up the new certificates by itself.

It hasn't. When the certificate option of an MCP tunnel in Claude Enterprise changes, added Docker Compose hosts still use the first install's certificate authority (CA). Each one has to be moved:

1. Wait until the second install passes the setup page's tool call test.
2. Remove the added host, using that host's own name and directory.
3. Add the host again from the second install, which is the new first host, again with the host's own name and directory.

He does this for every added host before he removes the first install, whose CA an Owner revokes only if nothing else uses it.